**Q: Which setting controls whether our users can give Claude longer jobs like research and document work in Claude Desktop on 3P? I'm building a managed config from scratch.**

In the managed configuration for Claude Desktop on 3P (the third-party deployment of the desktop app), that switch has been `coworkTabEnabled`, shown in the app as "Allow tasks". It is a boolean, it defaults to `true`, and it has existed since version 1.9659.0. While it is on, Claude can work on longer tasks such as research, analysis and documents.

For a new configuration, don't build on it. `coworkTabEnabled` is deprecated and accepted only until December 17, 2026. Its replacement is `desktopHome`, so use that key instead.